A newly appointed admin at a regional retailer has to tailor Claude for the merchandising team. She has never built such a setup and would like a single place to see what is already installed.

Cowork's "Customize" menu, which Anthropic introduced on February 24, 2026, addresses both needs. It is a unified menu that consolidates plugins, skills, and connectors so that admins can see and manage everything in one place. Plugins are the packages that, according to Anthropic, turn Claude into specialized agents for a role or department.

She has two ways to create one: she can set it up from a starter template or build it from scratch. Claude guides the setup by asking questions, which serve to tailor the skills, commands, and connectors (MCPs) to her company. All of this setup work lives in the Customize menu.